**`model_not_found` in the Agent SDK**

`model_not_found` is the structured error to handle in the Agent SDK when Claude Code's "There's an issue with the selected model" error occurs, meaning the model name wasn't recognized or the account lacks access. Handle it to surface your own retry or model picker. The error text carries no trailing hint here, because the model is set programmatically. In TypeScript, set `model` on `Options`. In Python, use:

```python
ClaudeAgentOptions(model=...)
```